An inventory-forecasting vendor is writing an offboarding script for clients who drop an add-on under which their Claude requests run without data retention. The draft wipes each client's eligibility flag unconditionally.

On Claude Platform, ending zero data retention (ZDR) for an end customer means one thing: stop sending that customer's requests with ZDR. For a vendor that separates traffic by workspace, those requests no longer go through the ZDR workspace.

The flag is a separate decision. It is the eligibility mark, the `efs_edc_20261119` key in `policy_attestations` on the customer's user profile, set with the `platform-efs-attestation-2026-11-05` beta. Remove it only if the customer doesn't also have Enterprise Frontier Safeguards through the vendor. The script needs a branch: stop ZDR traffic for every departing client, leave the mark in place for those with Enterprise Frontier Safeguards, and clear it for the rest after their ZDR traffic has stopped.